Shahboz Ibragimov, a business development representative on Anthropic's Japan team, prototyped his whole agent fleet in Claude before he used Claude Managed Agents. The prototype had three pieces: a skill per agent holding the instructions for one job, a scheduled task for each skill, and a shared folder on his laptop serving as the knowledge base that every skill wrote its learnings into. In October 2026 he suggested starting in Claude and moving agents to Managed Agents once there are more than one can comfortably keep track of.